**Revenue chart as citable search content?**

*My index stores slide decks, and some hits are just a chart. I believed a `search_result` block's `content` took the same block types as a normal message. Correct?*

No. Inside a `search_result` block, the Claude API supports text content only: `content` is an array of text blocks, with no images or other media. For a chart hit, put a written version, such as the slide's caption or its figures, in the search result. If Claude should see the picture too, send it as a separate image block beside the search results in the user message, where block types can be mixed. That option doesn't extend to a `tool_result`, since one containing a `search_result` may contain nothing else.